**Pre-training and fine-tuning**

Pre-training and fine-tuning are the processes through which large language models (LLMs) like Claude learn. Both belong in a description of how such a model is trained, so naming only one of them leaves the account incomplete. Claude Academy explains the pair in the video of its "Generative AI fundamentals" lesson, which is part of the AI Fluency Framework Foundations course.